**Q: We build on the Claude API and have an organization in Claude Console. I assumed any org with an admin key could list connector requests. Can we use this?**

No, that assumption doesn't hold. The Connectors API, which includes List Connector Requests (`GET /v1/organizations/connector_requests`), is in beta and available to Claude Enterprise organizations only. Claude Platform organizations, the ones managed in Claude Console, don't have access to it.

A second exclusion applies as well: organizations with HIPAA readiness enabled cannot use the Connectors API either. The endpoint reports the requests that members make in claude.ai's connector directory, and an eligible Claude Enterprise organization calls it with the beta header `anthropic-beta: ce-connectors-2026-09-16` on every request.